**Rules for memory paths?**

*Claude API memory store. What makes a `path` valid? Can I send `notes.md` or `/a/../b.md`?*

Neither of those works. In the Claude API's beta memory stores, a `path` has to start with `/`, which rules out `notes.md`. It is made of 1 to 20 segments, the parts between slashes, and no segment may be empty, `.` or `..`. That rules out `/a/../b.md`, and also `/a//b.md`.

The whole path can be at most 1,024 bytes long, its minimum length is 2, and it must match the pattern `^(/[^/ ]+)+$`. Both `/P` and `/projects/foo/notes.md` are valid values to send to `POST /v1/memory_stores/{memory_store_id}/memories`. Paths also have to be in Unicode Normalization Form C and free of control and format characters and of U+2028 and U+2029.